Answering tool calls until Claude finishes means repeating one cycle: gather every call's result, extend the conversation, and send it again. In the beta Anthropic Rust SDK, the extension is two `add_message()` calls, the reply first and `MessageParam::user(results)` second. The signal to run another cycle is a `stop_reason` of `Some(StopReason::ToolUse)`. This example assumes `params` is mutable and includes a tool with input type `GetWeather`.

```rust
let mut reply = client.messages().create(&params).await?;
while reply.stop_reason == Some(StopReason::ToolUse) {
    let results = reply
        .tool_uses()
        .map(|call| {
            let GetWeather { city } = call.parse_input()?;
            Ok(call.result(format!("It's sunny in {city}")))
        })
        .collect::<anthropic::Result<Vec<_>>>()?;
    params = params.add_message(reply).add_message(MessageParam::user(results));
    reply = client.messages().create(&params).await?;
}
println!("{}", reply.text());
```